**Projects in Claude: what they are and how they grow**

A project in Claude is a self-contained workspace. It has its own memory, chat histories, knowledge base and customized instructions, so it works as a dedicated environment for one stream of work. People use projects to store knowledge that Claude should reference, to group related chats around a topic or work area, and to give team members the same context.

The knowledge base is the set of documents uploaded to the project. Claude references those documents across all chats in that project, which removes the chore of attaching the same files again and again. Every conversation opened inside the project automatically has access to the knowledge base and follows the project instructions.

Large collections are handled through Retrieval Augmented Generation (RAG). When project knowledge approaches the context window limit, Claude stops loading everything at once. It searches the project's files and retrieves only what is relevant to the question. The switch is automatic and expands capacity by up to 10x while maintaining response quality.

Sharing belongs to the Claude for Work plans, meaning Team and Enterprise. On those plans teammates can work from the same context, instructions and accumulated knowledge. A shared project has three permission levels:

- **Can view:** members see the contents, access the knowledge and chat, but cannot make changes.
- **Can edit:** members modify instructions, update knowledge, manage other members and contribute to the project.
- **Owner:** the project's creator controls everything, including whether it is shared with specific people or visible to the entire organization.